The root-cause-capa skill in Claude for Manufacturing reads work orders, lots and material receipts from the plant's ERP, either Oracle NetSuite or Infor M3. It records a limitation for the second: Infor M3 receipts carry no lot. In that case the skill asks for the lot-to-receipt link, and it treats the link as unverified until it has been confirmed.